`access_as_user` is the delegated permission on Anthropic's connector app that an organization's desktop client app needs for the remote Microsoft 365 connector. The desktop client app is the public client, registered in Entra, that Claude Desktop on 3P signs in as. In that registration, the administrator opens **API permissions → Add a permission → APIs my organization uses**, searches for `Anthropic` or pastes the connector app ID, picks **Delegated permissions → access_as_user**, and selects **Add permissions**. Selecting **Grant admin consent** for the organization finishes the step.